**Q: Is Claude's 10x Genomics extension only for hardcore bioinformatics people? I manage a core facility and I'm wondering whether it fits us.**

Core facility managers are one of four groups that the 10x Genomics integration, a desktop extension in the Claude Desktop App, is intended for:

- **Core facility managers** process samples for multiple research groups and need to manage numerous analyses.
- **Computational biologists** analyze single cell genomics data and want to streamline cloud-based analysis workflows.
- **Bioinformaticians** process multiple samples and need efficient batch processing.
- **Research scientists** generate single cell data in the lab and want an intuitive interface for running standard pipelines.

Anyone in these groups needs a 10x Cloud Analysis account to use it.